A team building a desktop research notebook already runs a Model Context Protocol (MCP) server that offers tools, prompts and resources. Their codebase has grown a file of hand-written mapping functions that reshape each MCP object into something the Claude API accepts.

The Anthropic TypeScript SDK ships MCP helpers for this job. They convert MCP types to Claude API types and so cut down the boilerplate. All four come from one beta import path:

```typescript
import {
  mcpTools,
  mcpMessages,
  mcpResourceToContent,
  mcpResourceToFile
} from "@anthropic-ai/sdk/helpers/beta/mcp";
```

`mcpTools` prepares MCP tools for `anthropic.beta.messages.toolRunner()`, the method that runs tools and passes results back to the model. `mcpMessages` converts the messages of an MCP prompt. `mcpResourceToContent` turns a resource into an item for a message's `content` array, and `mcpResourceToFile` turns a resource into a value for `anthropic.files.upload()`.